**Any risk in upgrading `axt-verify` early, while our Access Transparency log is still writing the old leaf version?**

The newer release also rebuilds earlier leaf versions (the field sets hashed into the log), so it verifies your transparency log, a beta feature, as before. Install it with the same line you used originally:

```bash
go install github.com/anthropics/axt-verify/cmd/axt-verify@latest
```

Keep running it with the same `--org`, the same `--state` file and the same schedule. One precaution: if you may go back to the earlier release, copy the state file before the newer release's first run, because an earlier release must not be given a state file that a newer one saved.